A machine shop owner is asked by her partner where the $14,720 on a bracket job came from. She cannot say which part is steel, which is machine time and which is heat treating.

The quote-build skill in Anthropic's Claude for Manufacturing plugin is written to make such a number traceable. In Step 4 it builds a make-to-order job's cost from material with its scrap allowance, labor, machine and burden, setup, outside processing and tooling. Every line says where it came from: standard cost, an actual purchase price with its PO and date, or the actual cost from a specific prior work order.

Labor, machine and setup take their hours from Step 3's ladder, which ranks evidence per operation (current routing, closed-job actuals, the confirmed design, first principles). The hours are used rung by rung, and one hours rule is never applied to the whole job.